The anthropics/claude-for-financial-advisors Code of Conduct, which governs Anthropic's GitHub project for the Claude for Financial Advisors plugin, leaves enforcement to the project maintainers. Participants who violate it may be warned, temporarily banned, or permanently removed from project participation, as the maintainers determine. The maintainers are not exempt: those who do not follow or enforce the Code of Conduct may face the same consequences.